About a month after launching his Jira Cloud app, an independent developer notices that it has stopped receiving event notifications. He changed nothing in the code and wonders whether Jira dropped the registration.

The likely explanation is expiry. According to the jira-api skill's endpoint reference in the claude-tag-plugins repository, Jira Cloud dynamic webhooks, the kind that OAuth2 and Connect apps register through `/rest/api/3/webhook`, auto-expire after 30 days. A registration left alone will lapse at that point.

The reference lists a call that extends the expiry:

```
PUT /rest/api/3/webhook/refresh
```

The developer can have his app send this request on a schedule shorter than 30 days, so that each webhook's expiry is extended before it runs out. The path is appended to the site's base address, such as `https://your-domain.atlassian.net`.